**Q: Is there a dedicated SDK client for Claude Models on Google Cloud (Anthropic managed), and is it out of beta? What does it take care of?**

There is one, named `AnthropicGoogleCloud`, and it's in beta. C#, Go, Java, PHP, Ruby, and Rust each use their own name for it.

The client does two jobs for you. It resolves your Google credentials, and it builds the base URL from your project, location, and workspace ID. For workspace routes, that URL looks like this:

```text
https://claude.googleapis.com/v1/projects/{project}/locations/global/workspaces/{workspace}/invoke
```

It picks up the project and workspace from the `ANTHROPIC_GOOGLE_CLOUD_PROJECT` and `ANTHROPIC_GOOGLE_CLOUD_WORKSPACE_ID` environment variables. If you're adapting a sample that creates the Claude API client and reads an API key, swap its import and client constructor for this client's.